A board member forwards Lukas, a strategy analyst at a restaurant software vendor, an article about a shift in the industry, with the note "What does this mean for us?" Lukas needs an orderly way to reply.

The Trend Analysis Framework in the competitive-brief skill of Anthropic's product-management plugin (repository anthropics/knowledge-work-plugins) asks six questions of each market trend:

1. What is changing? Describe it clearly and specifically.
2. Why now? The driver may be technology, regulation, behavior or economics.
3. Who is affected? Name the customer segments or market categories.
4. What is the timeline: now, 1-2 years, or 3-5 years?
5. What is the implication for us and our product strategy?
6. What are competitors doing in response?

The board member's question is the fifth one, and the first four give Lukas the description, cause, audience and timing behind his answer.